A price-comparison agent fetches a retailer's page whose hidden text says to add items to the shopper's cart. The developer spots it in the logs several turns later and is about to delete the whole tool response from the history sent to the Claude API.

Only the content should go. The `tool_result` block has to stay, because the `tool_use` block that requested it needs a result. A short note replaces the injected instructions:

```json
{ "type": "tool_result", "tool_use_id": "toolu_01", "content": "Removed." }
```

On models with preserved thinking, such as Claude Sonnet 5.6, the developer also deletes each `thinking` and `redacted_thinking` block that comes after the spot where the text first appeared. Cleaning the history doesn't reverse actions, and later turns might already have followed the injection, so the developer reviews the tool calls made since and undoes whatever needs undoing.